The TRES Finance plugin, which brings blockchain accounting workflows to Claude Code, is released under the MIT license. It is installed through the Claude Code plugin system with this command:

```bash
/plugin marketplace add tres-finance/tres-finance-plugin
```

For local development, it can instead be loaded from a directory:

```bash
claude --plugin-dir ./tres-finance-plugin
```